**Q: I'm writing an interceptor for anthropic-sdk-java that retries and also looks at the body. What will review catch?**

Two of the repository-specific rules in the REVIEW.md of the Anthropic SDK for Java apply, and both are reported as Important. The first is an `HttpResponse` that a client, backend or interceptor neither returns nor closes on a path that retries or throws. Before your interceptor retries or throws, the response it holds has to be closed unless it is returned. The second is a request or response body that code reads and then also sends or returns, with no `buffered()` first. If your interceptor reads a body and then passes it along, call `buffered()` before the read.